**Q: One of our long-running rollup rules shows only a handful of matches in the preview. Does that mean it's dead weight?**

Not on that number alone. When reviewing an existing Active or Pending rule in Mode B, its standalone review mode, the tres-rollup-review skill in the TRES Finance plugin for Claude Code says a low count from Check 1, the preview-based impact check, does not make the rule useless. A running rule has already rolled up its pool, and those rollups are excluded from the preview. The skill has Claude also count what the rule produced:

```graphql
subTransaction(type_In: ["rollup","rollup_fee"], typeId: "<rule_id>") { totalCount }
```

Both numbers are reported: "currently matches N new sub-txs; has already produced M rollups".